A business that keeps its books in NetSuite gets the same Cash & Finance metrics in its pulse report as a business on another supported ledger: cash, receivables, and profit and loss. Anthropic's Small Business plugin, in the `data_sources.md` reference of its business-pulse skill, covers all of these in a single mapping for NetSuite, pointing Claude to `ns_runReport` or `ns_runCustomSuiteQL`.